Priya Raman maintains the storefront theme for a small ceramics shop that runs on Shopify. Most of her day goes into template files, and she wants to know whether Claude has a plugin that brings language server support to those templates.

The plugin she is looking for is Liquid LSP, listed in the Claude plugin marketplace at claude.com/marketplace/plugins/liquid-lsp. Shopify makes it. Its listing describes it as "LSP integration for Shopify Liquid templates via the Shopify CLI theme language server."

That description fits her case in two ways. Liquid LSP targets Shopify Liquid templates, which are the files she edits. The language server (LSP) integration comes through the theme language server of the Shopify CLI, Shopify's command-line tool. Priya can find the plugin in the Claude marketplace under the name Liquid LSP, with Shopify shown as its maker.